**HTTP-layer capture when diagnosing preserved thinking**

HTTP-layer capture means recording Claude API requests with an SDK hook, a logging transport or a proxy. It is the preferred method, where possible, for diagnosing preserved-thinking breaks. On models such as Claude Mythos 5.2 and Claude Haiku 5.5, the API recomputes the record held in each `thinking` block's `signature` from the conversation as sent and requires a match. A capture built from the application's own message objects hides exactly the re-serialization that this check catches.